**Same-organization key for replays**

A same-organization key is a Claude API key belonging to the organization that produced a captured conversation, and it is the key to use when replaying that capture to study preserved thinking. With a key from a different organization, the capture's `thinking` blocks are still dropped, but the drop is not diagnosed. Such a result teaches nothing about whether the harness, the code that assembles and resends history, is editing the conversation.